**Decision guide: choosing a practice setting in privacy-legal**

During setup, the `cold-start-interview` skill of the privacy-legal plugin (part of Anthropic's claude-for-legal repository) asks where you practice. Your choice feeds the escalation matrix that every skill uses to decide who a matter goes to next, and it reshapes some questions about authority over data processing agreements (DPAs). Five answers are offered.

**Do you work alone or in a small firm with no hierarchy?** Choose solo / small firm. Claude is told to skip the internal escalation chain. The "escalate to" column of the escalation table becomes outside counsel or "no further escalation," and for DPA negotiation "consult outside counsel" replaces "escalate to GC" where applicable.

**Is there someone above you at a firm?** Choose midsize / large firm. The questions cover the approval chain, billing thresholds, and who signs off above you.

**Are you inside a company?** Choose in-house. Expect the full escalation matrix: who the general counsel or chief legal officer (GC/CLO) is, the reporting line of the data protection officer (DPO), when Security is looped in for a breach, and when something goes to the business.

**Do you work in government, legal aid or a clinic?** That option routes toward a supervision model. It covers the supervising attorney, how data protection impact assessments (DPIAs) and data subject access request (DSAR) responses are reviewed, the sign-off chain before external communication, and any restrictions on your practice.

**Does none of these describe you?** The fifth option is to say so, and the interview adapts.

Whichever you pick is recorded in the practice profile's `## Who we are` section under this label:

```
**Practice setting:**
```